Ben, who builds an MCP client for a support team, spots a base64-looking string in a server's unfinished reply. He considers decoding it for a progress display, and sending an empty placeholder whenever a server omits it.

Both ideas break the client rules of Model Context Protocol proposal SEP-2322 (Multi Round-Trip Requests, created 2026-02-03). The reply is an `InputRequiredResult`, and the string is `requestState`, which is meaningful only to the server. A client that receives it MUST echo back the exact value when retrying the original request. It MUST NOT inspect, parse, modify or make any assumptions about the contents.

So if the result holds `"requestState": "foo"`, the `params` of Ben's retry hold `"requestState": "foo"` unchanged. If the `InputRequiredResult` has no `requestState` field, the client MUST NOT include one in the retry, which rules out the placeholder.